Two questions came up in code review at a theater-ticketing company. A pull request lets Claude continue long program notes after a pause instead of starting over. The reviewer wanted to know what the dated string in the request was, and whether the capability is generally released.

The capability is Resumable Messages, and it is in beta. The dated string is its beta header:

```
resumption-2026-10-08
```

As a beta feature, Resumable Messages is provided under the company's agreement with Anthropic, such as the Commercial Terms of Service (https://www.anthropic.com/legal/commercial-terms), and under the Beta Services section of the Service Specific Terms (https://www.anthropic.com/legal/service-specific-terms). The author can note both in the pull request: the header value that identifies the beta, and the two sets of terms that cover it. For cost, the API bills each request of a resumed turn that it serves, retries included.